To help crawlers find her remote MCP server's metadata, backend engineer Lucía drafts a response header on the main endpoint that points to a description file. A colleague notes that the crawler must already know the endpoint to see it.

SEP-2127 (created 2026-01-21, now Final), which chartered MCP Server Cards, weighed this design. It considered advertising card locations in HTTP headers, similar to Link headers. The proposal granted that this could work, but noted that it requires an HTTP request to the main endpoint first, which eliminates many benefits of pre-connection discovery.

A Server Card is a public document describing a remote Model Context Protocol server's identity and connection details. Lucía can host hers at the recommended `<streamable-http-url>/server-card`, then link or embed it in an AI Catalog at `/.well-known/ai-catalog.json`, a predictable location that needs no prior knowledge of her configuration.